Putting a domain in the `allowed_domains` list of a web search or web fetch tool does not guarantee that the Claude Messages API permits it. If the list has a domain those tools may not use for that request, the call fails with status 400. The caller finds the entries to delete in the error's `domains` field, takes them out of the list and sends the request again. The code for this failure is `domain_not_allowed`.